**Timeline of a reporting job: late input, output file, teardown (Managed Agents, Claude PHP SDK)**

A nightly reporting job shows how one Claude Managed Agents (beta) session moves from open to deleted.

*02:00.* The job creates a session, a single run of an existing agent inside an environment.

*02:10.* A late CSV has been uploaded and is available as `$file`. The session does not have to be recreated, because its resources can change after creation. `$client->beta->sessions->resources` provides `add`, `list` and `delete`, and the job calls the first:

```php
$resource = $client->beta->sessions->resources->add(
    $session->id,
    type: 'file',
    fileID: $file->id,
);
echo "{$resource->id}\n"; // "sesrsc_01ABC..."
```

*02:40.* The agent has finished, and the job collects a file from the session. It scopes the beta files listing to the session's `sesn_` ID, passes the Managed Agents beta flag, downloads the first entry and writes it to disk:

```php
$files = $client->beta->files->list(
    scopeID: $session->id, // e.g. 'sesn_abc123'
    betas: ['managed-agents-2026-04-01'],
);
$content = $client->beta->files->download($files->data[0]->id);
file_put_contents('output.txt', $content);
```

*02:45.* With the output saved, the session is removed:

```php
$client->beta->sessions->delete($session->id);
```

*Month end.* A separate maintenance task reviews environments. It calls `$client->beta->environments->list()` to see what exists and `retrieve($environment->id)` to inspect a particular one. For environments that are no longer wanted, the same service offers `archive($environment->id)` and `delete($environment->id)`, and the delete applies only when no session references that environment.